A developer on Amara's team is ready to connect a reporting tool to their Claude for Government organization and needs a credential that works without a sign-in. Amara, an Owner, creates an admin API key, which is read-only:

1. In the organization admin portal, she opens **Settings > Admin API keys**.
2. Under **This key can read**, she checks that **Compliance activity feed**, **Usage and cost reports**, or both are selected. The first needs the **Compliance API** setting on, and the second needs the **Analytics API** setting on.
3. She types a name and clicks **Create key**.
4. She copies the key, stores it somewhere safe, and clicks **Done**.

The copying step matters because the full key appears only once. Should Amara lose it, she can't view it again; she has to create a new key and revoke the old one.